**Claude Tag pre-call brief**

A pre-call brief from Claude Tag pairs what is in the system with what was discussed in the Slack channel. A user requests one by pasting a message like this in the account or deal channel:

```text
@Claude brief me on Initech before my 2pm: account history, recent activity, and anything discussed in this channel lately.
```

Claude posts the brief in that thread. The channel needs a Go-to-market connection such as Salesforce, HubSpot or Gong.